**Q: I had a long chat with Claude in a Google Slides deck on my laptop. On my desktop the same deck shows an empty sidebar. Isn't history tied to my Claude account?**

It isn't. Claude for Google Workspace (the beta sidebar in Docs, Sheets, and Slides) stores chat history locally in your browser, separately for each file. The conversation comes back when you reopen Claude in that file in the same browser, so yours should be waiting on the laptop.

History does not sync across devices or browsers, which explains the empty sidebar on the desktop. A copy of the file also starts fresh, without the original's conversation. To remove saved history, clear it from Settings in the sidebar.